A teacher who wants a thorough grounding in AI Fluency before turning to classroom applications can take "AI Fluency: Framework & Foundations" and "AI Capabilities and Limitations" first. The reason for that order is that the educator curriculum gives the foundational concepts only light coverage. The curriculum these two courses prepare for is Claude Academy's "AI Fluency for pK–12 educators."